If the upload directory is `/task/uploads` on the host running the Anthropic Python SDK, it must also appear as `/task/uploads` inside the browser's container. The reason is where paths get judged: the ready-made file policy for `browser_toolset_20260801` examines them on the SDK's machine, not in the container. That policy is `BetaLocalFilePolicy`, and it is passed to your driver (`MyBrowser` here) as `file_policy`. Hosted browsers cannot mount upload roots, so this arrangement does not apply to them.

```py
from anthropic.tools.browser import BetaLocalFilePolicy

browser = MyBrowser(
    backend,
    file_policy=BetaLocalFilePolicy(upload_roots=["/task/uploads"], download_dir="/task/downloads"),
)
```